An agent on Claude Platform on AWS that should think after its tools return can run through Managed Agents or the Messages API with the same choice of Available models. That choice covers Claude Haiku 5.5, Claude Sonnet 4.6, 5, 5.5 and 5.6, Claude Opus 4.6, 4.7, 4.8, 5, 5.5 and 5.6, and Claude Fable 5, 5.1 and 5.2, while Claude Mythos models are absent from the list. A Messages API beta with deprecated extended thinking adds Claude Haiku 4.5 and Claude Opus 4.5. The feature's name is interleaved thinking.